When a vendor statement and a business's ledger show different amounts, the usual explanation is a partial payment or a credit memo. If the books hold an item that the statement omits, it has often been paid and applied already, which is why confirming comes before chasing. If the statement lists an open item that the books lack, the owner never received that bill and the vendor should be asked for a copy. These readings guide statement reconciliation in the ap-processor skill of Anthropic's small-business plugin.